A competitive analysis connects to product strategy by answering four questions. Which work should be built, accelerated or deprioritized? Where should the product differentiate, and where should it reach parity? How should positioning or messaging change? What needs monitoring from here on? In the product-management plugin from anthropics/knowledge-work-plugins, the competitive-brief skill collects these questions under the heading Strategic Implications.